# Which mode will my session start in? A guide for Claude Code 2.1.326

Claude Code 2.1.326 changed when sessions begin in auto mode and when they begin in Manual mode. These questions help predict the outcome.

**Does your organization have the Claude Code + Cowork HIPAA configuration?** If so, terminal and VS Code sessions begin in auto mode by default. Use `disableAutoMode` to turn that off. When such a session connects directly to the Anthropic API, its actions in auto mode are checked by the server-side classifier, the same treatment other organizations get.

**Is no mode set, and has the organization's policy not loaded?** A terminal or VS Code session in this state opens in auto mode, not Manual mode.

**Did the session start in auto by default?** Then it can still switch. When settings load, it adopts a server-managed `defaultMode`. It falls to Manual mode when settings fail with no stored copy and, in addition, policy fails or requires it.

**What happens to shell commands once you are there?** The same release made shell handling stricter, so a familiar command may not go through. Auto mode now halts some shell commands that it allowed before. Some Bash commands on macOS that previously ran now prompt or are refused. In Code Mode, the `$` shell helper rejects some values with an error and executes nothing when it does.